The Streaming messages events that carry standard tool use on the Claude API also carry fine-grained tool streaming, the mode that sends tool input without buffering or validation. No separate event format exists for it. The client's job is to accumulate the fragments into the full tool input and guard the JSON parse, since the result might not be valid. When the input cannot be parsed, it can be returned to Claude.